**`api_key` in the `anthropic` Python package 2.0.0**

`api_key`, the argument that gives `Anthropic` or `AsyncAnthropic` a Claude API key, is sent in `Authorization` by the Python SDK for API version `2026-10-21`. That is the header `auth_token` already uses. `ANTHROPIC_API_KEY` is treated the same way, and so are `api_key` and `ANTHROPIC_AWS_API_KEY` for `AnthropicAWS`. Two clients are unaffected: `AnthropicFoundry` still sends `x-api-key`, and `AnthropicBedrockMantle` sent a bearer token before this release.